A network engineer suspects that a load balancer and a cluster edge are each sending out far more than they take in. He has two separate screenshots with different units, and comparing them is guesswork.

The charts reference of the claude-tag-oncall plugin for Claude Tag fixes the layout for this kind of picture, which it calls an ingress/egress graph: traffic in versus traffic out at a boundary. Inbound and outbound traffic go on one panel in the same units, either bytes/s or requests/s. The purpose is to make asymmetry between the two directions visible. When there are several boundaries, each one gets its own panel.

His question therefore produces two panels, one for the load balancer and one for the cluster edge, each carrying both directions in a single unit.